A general counsel at a retail chain has already described the company's locations and review triggers to Anthropic's employment-legal plugin, part of the claude-for-legal repository, and asks why setup still wants paperwork from her.

The cold-start-interview skill regards that paperwork, which it calls seed documents, as the most important part of setup. Its wording to the user is: "I want to see how your team actually works, not just what your policies say." Written policy shows intentions, while real documents show practice, including what the team actually approves.

Two things are requested. The first is the current version of the employee handbook. The second is a set of recent employment documents, such as termination memos, offer letters and severance agreements, where more is better. The handbook feeds /policy-drafting and /hiring-review, and the employment documents feed /termination-review and /hiring-review.